Ines finished `claude auth login`, saw "Signed in to the organization", and started Claude Code to refactor a billing service. Every prompt she types is refused.

Her company manages Claude Code from the Enterprise Admin Console and routes model requests through a gateway that has its own sign-in. When a gateway or Amazon Bedrock proxy has its own sign-in, Claude Code refuses each prompt until the developer completes it, and tells them what to do. Ines signs in a second time from inside Claude Code and follows the steps:

```text
/login
```

The second sign-in is also needed when Claude Code signs developers in with in-app Google, Workforce Identity, or Entra ID sign-in. If the sign-in goes through the organization's identity provider, Google, or Microsoft Entra ID, developers who use VS Code run `claude auth login --organization-gateway` in a terminal instead.